`--ax-screen-reader`, `CLAUDE_AX_SCREEN_READER`, and `axScreenReader` all control Claude Code's screen reader mode, which prints plain linear text for screen readers. They have a fixed order of precedence when combined. Claude Code applies the `--ax-screen-reader` flag over the `CLAUDE_AX_SCREEN_READER` environment variable, and it applies the environment variable over the `axScreenReader` setting.